Restoring last year's setup for a film festival, a developer replays a saved request that configured Claude in the programming team's Slack channel. It worked back then, but now it returns `400`:

```text
settings.environment_id: the environment is archived
```

The request goes to the Claude Tag API, which is in beta for Claude Enterprise organizations only, and this message belongs to the code `environment_archived`. The saved value in `settings.environment_id` names an environment that is archived, and the setting has to name an active one. The developer replaces the old ID with that of an active environment and sends the request again.

This differs from `environment_not_found`, which has status `404` and means that the setting names no environment or runner pool that the organization can use there.